# Review Checklist for a Proposal Drafted with proposal-builder

This checklist follows the fallback layout of the proposal-builder skill in Anthropic's Small Business plugin, which applies when the owner has no proposal template. It covers identifying details, price, dates and file format.

**Header and terms**
- The header shows both parties: the owner's business name and contact, and the customer's name and contact.
- It also shows the date, a proposal number and a validity date. The validity date is the owner's protection when material prices move.
- The "Terms" part addresses five things: deposit, payment schedule, change-order process, warranty and validity window.

**Price**
- "Investment" is the skill's heading for the price, and each line under it is one that the customer recognizes as a decision.
- Options, if there are any, are laid out as clearly labeled tiers, and the recommended tier is named.
- Numbers in the price table are right-aligned and formatted as currency.

**Dates**
- "Timeline" states a start window and a duration.
- It says what would shift them. Permit approval, equipment lead time and customer access are the skill's examples, and it describes a timeline without dependencies as "a promise the owner cannot keep."

**Files and layout**
- Both a DOCX and a PDF are delivered, every time. The customer wants the PDF, and the owner sometimes needs to edit.
- The owner's logo and colors appear when they are available from the template or brand assets.
- The footer carries page numbers and the proposal number, so that pages don't get separated.
- If the document runs past two pages, the signature block has a page to itself.